**Dates, sources and format come first**

Which days should be covered, where should the search run, and what should the finished document look like? Answering those three questions is how a user starts a weekly plan in Claude. The dates might be a Monday-to-Friday range. The sources might be an Outlook calendar and Outlook inbox, which Claude reaches through its Microsoft 365 connector. The format might be an overview document that separates high-priority email from email that can wait. All three answers belong in the opening request to Claude.